Code written for a simple chat agent at a seed supplier breaks out of the event stream once the session goes idle. The same code now drives a Claude Managed Agents (beta) agent that rewrites hundreds of catalogue entries in a dynamic workflow run, and one day it exits with the rewrite unfinished.

While a run is running, the session stays `running` and sends no `session.status_idle`. There is one exception: an idle with `requires_action`, sent when no thread is working and one thread waits on the client. A paused run is different, because it doesn't keep the session `running`. An exit rule based on idles can therefore fire while paused runs are still open.

The fix is to track runs from `workflow_run.created` to `workflow_run.status_ended` and to leave at an `end_turn` idle only when none is open.